Counting tokens might look like a read-only activity, but in Claude Models on Google Cloud (Anthropic managed) the read-only role doesn't cover it. That role, Claude Viewer (`roles/claude.viewer`), is limited to the `get` and `list` permissions on workspace resources. Token counting is grouped with sending messages, under creating and changing workspace resources. The lowest predefined IAM role that permits either action is Claude User, `roles/claude.user`.